`ReadAsStream()` on the `HttpResponse` from `client.Files.Download` gives a `Stream` that can be copied straight into a local file. The example uses the Anthropic C# SDK (12.41.0 or later, no beta header) to fetch a Claude Files API file by ID and write it to `output.csv` with `CopyToAsync`.

```csharp
using System.IO;
using Anthropic;

AnthropicClient client = new();

using var download = await client.Files.Download("file_011CNha8iCJcU1wXNR6q4V8w");
await using Stream body = await download.ReadAsStream();
await using FileStream target = File.Create("output.csv");
await body.CopyToAsync(target);
```